**Q: I'm new to AWS and was handed three values: an access key ID, a secret access key and a session token. I want to list a Claude workspace's rate limits with curl. The first two seem to go in `--user`, but where does the third one belong?**

It goes in a header named `x-amz-security-token`. When you call List Workspace Rate Limits on Claude Platform on AWS, the three credentials are split like this:

```bash
--aws-sigv4 "aws:amz:$AWS_REGION:aws-external-anthropic" \
--user "$AWS_ACCESS_KEY_ID:$AWS_SECRET_ACCESS_KEY" \
-H "x-amz-security-token: $AWS_SESSION_TOKEN"
```

The access key ID and secret access key feed curl's SigV4 signing (the AWS way of signing requests) through `--user`. The session token travels alongside them in its own header. Add these lines to a GET request for `https://aws-external-anthropic.$AWS_REGION.api.aws/v1/organizations/workspaces/$WORKSPACE_ID/rate_limits`.